**Does one turn from Claude Fable 5 in the middle of a Claude Fable 5.1 conversation break the chain of thinking blocks?**

No, provided your client keeps the history intact. When the conversation returns to Claude Fable 5.1, it reads everything again: its own blocks from before the switch, the older model's thinking block, and the blocks it produces after coming back. This was observed through four turns. A Claude Fable 5.1 block created after the older model's turn is valid, and the chain is unaffected by another model's turn in between.

The view from the older model is narrower. Send that same four-turn history to it, and the Claude API drops exactly the Claude Fable 5.1 blocks for that request while keeping the older model's own block.